Kenji, an integrations engineer at a retailer, notices that his report of where a new Claude Code secret may be sent stops at exactly 100 host names, although a teammate insists they entered more.

Both can be right. In the Compliance API feed (`GET /v1/compliance/activities`), the `ccr_agent_proxy_credential_created` activity for a Claude Code agent proxy credential has an optional `host_constraint` array. It lists the host name patterns the credential may be sent to, either exact names like "api.example.com" or patterns like "*.example.com". The array includes at most 100 entries. The boolean `host_constraint_truncated` tells whether the list was capped: when it is true, some configured patterns are missing from the event. Kenji changes his report to read that flag and label such rows as incomplete, so nobody treats the 100 entries as the whole configured set.